Priya runs IT for a logistics company on a Claude Enterprise account. Her monthly usage dashboard has started to drift from its usual pattern, and she wants to know whether Anthropic changed anything on its side.

An entry in the Claude changelog dated Nov 20, 2026 is relevant. It announced that the Claude Enterprise Analytics API changed how it counts sessions for chats in Chat and Cowork unified. The entry is listed for Enterprise accounts and for IT and admins, so it applies to Priya's role.

The API now counts such a chat as a session on each UTC day that Claude successfully runs a Bash command or creates or edits a file in that chat. Anthropic said that the change is rolling out gradually, so Priya shouldn't assume that every chat switched on the announcement date.